On her first week as a support agent, Hana writes two help articles. One explains why pages load slowly, and the other explains a confusing line on an invoice. She needs to know where customers would look for each.

The category structure suggested by the `/kb-article` skill answers this. That skill belongs to the customer-support plugin in Anthropic's knowledge-work-plugins repository and drafts knowledge base articles. Two of its top-level categories look like this:

```
Troubleshooting
├── Common errors
├── Performance issues
└── Known issues

Billing & Account
├── Plans and pricing
├── Billing questions
└── Account management
```

Hana's slow-loading article fits Troubleshooting, under Performance issues. Her invoice article fits Billing & Account, under Billing questions. An article on a documented bug would go in Known issues, and a comparison of plans would go in Plans and pricing. The skill's aim is a hierarchy that matches how customers think.